At an online bookshop, a cataloging agent finishes a batch of titles and runs a sandbox script that calls the Claude API to hand the batch to a pricing agent. That call is on the team's list to move out of the `limited` cloud sandbox.

Claude Managed Agents (beta) offers multiagent orchestration as a replacement for calls that pass work between agents. Two things must be true first. Both agents can run in the session's organization, which is the organization that runs the session. They can also safely share one sandbox, including its files and its vault credentials. If the pricing agent has to stay in a distributor's organization, or shouldn't see the cataloger's vault credentials, orchestration is ruled out. The team then uses another option, such as a narrow custom tool that its application runs or a call from its own servers.